# What the gateway egress allowlist does in a Code tab session

The egress allowlist from a Claude apps gateway applies to a Claude Desktop Code tab session under a `cli` policy once the `parentSettingsBehavior: "merge"` opt-in is set, which lets the settings Claude Desktop passes to Claude Code take effect. Its effect depends on the tool. Shell commands are limited by the allowlist where the sandbox runs. `WebFetch` is treated differently: hosts on the list are allowed, while hosts not on it are not blocked.